**Q: I noticed something called Brightcove while browsing plugins for Claude. What is it, and why would I add it?**

A: The Brightcove plugin is listed in the Claude marketplace, and it lets you manage Brightcove videos, players, live streams, analytics and more from Claude. Brightcove itself is a video service. Its marketplace listing describes it as "a leading video platform for hosting, managing, and delivering video." The plugin works through the Brightcove MCP server, which connects Claude to a Brightcove account, so it is useful to people who have video content on Brightcove. Using it requires a Brightcove account with the MCP server enabled. The listing page has an "Add to Claude" link.